Zero Data Retention (ZDR) on Claude for Enterprise gives qualified enterprise customers two things together. They can use Claude Code without Anthropic storing prompts and responses after they are returned, except where needed to comply with law or combat misuse. They also have access to four administrative capabilities: cost controls per user, the analytics dashboard, server-managed settings, and audit logs.